**Q: What identifies which customer a request belongs to when we run EFS on Google Cloud? Is it a sign-up thing we do once?**

A user profile identifies the customer, and its ID travels with every request, not only the first. Under Enterprise Frontier Safeguards (EFS, beta) on Claude models on Google Cloud (Google managed), each end customer (one of the customers you serve Claude to) has a user profile of their own inside your Anthropic organization. Whenever you make a request for that customer, you send that profile's ID.

Several end customers' requests can pass through the same Google Cloud project. Because each has a separate profile, an issue with one of them can be isolated from the rest.